`~/workspace` is the working directory to create on macOS for a self-hosted Claude Managed Agents worker (beta). It replaces `/workspace`, which `mkdir` can't create because the macOS root volume is read-only. The SDK doesn't expand `~`, so give the worker the full path that this command prints:

```bash
echo ~/workspace
```